# Path guide to nested attributes in `anthropic_beta_agent`

Several values in the `anthropic_beta_agent` data source sit two or three levels deep. The data source belongs to the Anthropic Terraform provider, which is in public beta, and it reads a Claude Managed Agents agent. The paths below are all read-only.

**`execution_identity.aws_role.role_arn`**
This String is the IAM role's ARN. It is the single field of `aws_role`, one of the two nested attributes of `execution_identity`, the attribute that describes the execution principal for the agent's runs.

**`execution_identity.service_account`**
The second nested attribute of `execution_identity` defines no fields, so nothing lies beneath this path.

**`mcp_servers.url.name` and `mcp_servers.url.url`**
`mcp_servers` is an attribute list. Inside each entry, a nested attribute named `url` groups a `name` String with a `url` String. Only the latter is marked Sensitive.

**`multiagent.coordinator.agents`**
This attribute list enumerates the agents that a coordinator may spawn as session threads. Every agent in it is resolved to a specific version.

**`multiagent.coordinator.agents.advisor` and `multiagent.coordinator.agents.agent`**
These are the two nested attributes of each entry in the coordinator's list. Under `advisor` is `model`, a String giving the advisor model id. Under `agent` are `id`, a String, and `version`, a Number.

**`model.effort.low`, `.medium`, `.high`, `.xhigh` and `.max`**
Effort, meaning how hard Claude works on each inference call, is exposed as five nested attributes, one per level. Like `service_account`, they have no fields of their own.